Finding research papers and then adding AI-generated columns to the results are the two main activities of a scholarly search plugin in the Claude marketplace, and its tool list is the same length. One tool is called `add-column` and the other is called `search-papers`. Together they make up the full set of tools listed for SciSpace.